**Mentioning an unsupported endpoint without crowding the instructions**

An endpoint like `api.example.com/v1/messages` may no longer be supported and still be useful as historical context. Mixing it into the main instructions of an Agent Skill on Claude Platform would clutter them, so the author sets it apart. It goes inside a `<details>` block that states the lack of support, labeled with `<summary>Legacy v1 API (deprecated 2025-08)</summary>`. The place for such blocks, and for deprecated approaches generally, is a part of the Skill titled "Old patterns."